**`media_processing_failed_error` and `file_not_found_error`**

Both types occur on `session.error` events in the Claude API's beta Managed Agents sessions, and both mean that the agent went on without an image or document. The cause differs. `media_processing_failed_error` says that the content of the image or document could not be read. `file_not_found_error` says that its File no longer exists or that the session cannot access it.